**During a gradual rollout, one chat may bounce between old and new Mythos versions. Do the model's reasoning blocks survive in both directions?**

Only going forward. The reasoning travels in `thinking` blocks that you pass back each turn. Claude Mythos 5.2 reads blocks written by Claude Mythos 5.1, so a move from `claude-mythos-5-1` to `claude-mythos-5-2` keeps the earlier reasoning.

Going back loses some of it. Claude Mythos 5.1 can't read Claude Mythos 5.2's blocks, so the API drops them and the request still succeeds, with no error to alert you.

The Fable models follow the same pattern: when a router or fallback moves a conversation from Claude Fable 5.2 to Claude Fable 5.1, expect Claude Fable 5.1 to work without the blocks Claude Fable 5.2 produced.